For live Zoom media pipelines, the partner-built Zoom plugin asks Claude to prefer the `build-zoom-bot` skill first. Stream types, capabilities, and implementation constraints specific to Zoom Realtime Media Streams (RTMS) come afterward from a background reference skill. That skill carries `user-invocable: false` in its front matter, and its listed triggers include "rtms", "real-time media", "live transcript", "raw audio", "websocket media" and "contact center voice media". Its name is `zoom-rtms`.